The datapack-builder skill from Anthropic's financial-services GitHub repository (investment-banking plugin) checks content completeness before a data pack, its standardized Excel workbook, is delivered. The checklist requires complete financial statements: income statement (IS), balance sheet (BS) and cash flow statement (CF). Operating metrics must be comprehensively captured, normalization adjustments documented and assumptions clearly stated. It further requires an executive summary that is clear, concise and impactful, compelling investment highlights, and market analysis that provides context.